# Configuration review: a PR Steward pilot on GitHub Enterprise Server

A team plans to pilot PR Steward, the Claude feature that pushes fixes to pull requests, on a GitHub Enterprise Server repository, running in a self-hosted environment. PR Steward is not on yet. The team's written plan reads:

```
Default branch:  pull request required, 1 approval
After a push:    existing approvals stay valid
Bypass list:     our Claude app, the runner's git identity
release branch:  no rules
Runs for:        Listed users only (github.com usernames)
```

**Default branch: fine.** One approval meets the minimum. Be aware that an approval from a session in a self-hosted environment can count as that approval. So can Claude's review, under a Claude Approvals policy that lets Claude approve.

**After a push: change this.** The rule should either dismiss stale approvals when new commits are pushed or require approval of the most recent push.

**Bypass list: remove both entries.** The Claude GitHub App has to stay off the ruleset's bypass list, and on GitHub Enterprise Server that means the app your organization created. The runner's git identity must come off too, since PR Steward runs in a self-hosted environment here.

**`release` branch: add rules.** If you want this branch protected from PR Steward's pushes, give it rules. Block force pushes on it if you want to keep its history.

**Runs for: fix the usernames.** This setting, under the **Steward** switch on the **Claude Ship** page, decides whose pull requests PR Steward works on. **Listed users only** suits a pilot better than **All eligible authors**. Enter the username that each person has on the Enterprise Server instance, and enter both usernames for anyone who also opens pull requests in your github.com repositories.